To give users a surface for moving concepts around, controls for marking them up, and text to paste back into Claude, a concept-map playground splits its page into an upper and a lower part. The lower part pairs a prompt output panel and its Copy button with a sidebar for actions, the node list, connection types and knowledge levels. Above both runs the canvas, where nodes can be dragged, edges are shown and hovering brings up a tooltip. This arrangement comes from the concept-map template of the playground skill in Anthropic's Playground plugin.